**Q: Our Claude Code subagent validates commands with a Bash script, and I've just moved to a Windows laptop. I figure I copy the `.sh` file over and `chmod` it like before?**

Windows takes a different route. Write the validation script in PowerShell and add `shell: powershell` to the hook entry. The `chmod +x` step is for macOS and Linux. The hook entry is the item holding `type` and `command` in the subagent's frontmatter, shown here in its Bash form from the example `db-reader` subagent:

```yaml
hooks:
  PreToolUse:
    - matcher: "Bash"
      hooks:
        - type: command
          command: "./scripts/validate-readonly-query.sh"
```

On Windows, that entry gains `shell: powershell`, and its `command` field must match the path of your PowerShell script.